Shared plugins need clear owners, according to Anthropic's article "The path to an AI-native SDLC". The article suggests two or three engineers from different teams, who approve the content and keep it current. At minimum, one person should hold authority over settings and plugins. Managed settings can install the plugins for everyone, which is part of making what a pilot team learned usable across the company.